**Before, during, and after: three ways to observe Claude activity**

Tools for overseeing an organization's Claude usage can be sorted by the moment at which they act.

**Before inference.** Inference hooks sit in the request path. Each governed prompt goes to the organization's AI security server ahead of inference, and the server can deny it in real time. Of the three mechanisms, this is the one that acts inline.

**While activity occurs.** Cowork's OpenTelemetry logging and Claude Code monitoring send per-event telemetry to a collector that the organization runs itself. The stream includes token, cost, and host metadata. It can be made to capture prompts and responses too.

**After the fact.** The Claude Compliance API, the set of endpoints under `/v1/compliance/*`, returns records when asked. For Claude Enterprise organizations it can list the sessions users run in apps and agents such as Cowork and Claude Code and return each retained transcript from Anthropic. That work needs a Compliance Access Key, and an existing one serves. Compared with inference hooks, the Compliance API returns richer data, for example organization settings and full non-text files.

The second and third mechanisms overlap on session content, since both can surface what a user and Claude exchanged. Anthropic's recommendation settles the overlap: retrieve the content of Cowork and Claude Code sessions through the Compliance API. A team that wants live token and cost metadata in its own collector uses OpenTelemetry, and a team that must stop a prompt from reaching the model uses inference hooks.